Evaluating an AI agent from end to end, reaching a fast decision on whether to switch to a new model, and remaining confident that a product meets the performance level its customers expect are all practices of teams that work with Anthropic's Applied AI team. Anthropic shows how those teams go about them in its on-demand webinar "Evals for AI Agents: How Product Builders Get the Most Out of Every New Model".